Zoom Device Authorization, also called the Device Flow, runs on a General app. Its grant type is the following string:

```
urn:ietf:params:oauth:grant-type:device_code
```

The industry name is the Device Authorization Grant, defined in RFC 8628. The `zoom-oauth` skill in the Zoom plugin for Claude recommends it for apps built for other users or accounts when the device has no browser, and gives a smart TV and a Meeting SDK device as examples.